**Do listed events and streamed events need different code to get at their ids? Java SDK, Claude Managed Agents.**

No, the same extraction works for both. Session events come in several variants, such as agent messages and status events, and the cross-variant `id` is read from the raw JSON. `_json().orElseThrow().asObject()` returns an `Optional<Map<String, JsonValue>>`, and the `id` entry of that map converts to a string:

```java
Optional<Map<String, JsonValue>> obj = event._json().orElseThrow().asObject();
String id = obj.orElseThrow().get("id").asStringOrThrow();
```

Here `event` can be a past event from `client.beta().sessions().events().list(session.id()).autoPager()` or a live one from `streamStreaming(session.id())`. `JsonValue` is `com.anthropic.core.JsonValue`. Reconnect logic depends on this symmetry: ids gathered from history are compared with ids from the live stream so that duplicates can be skipped.